A solo founder named Daniel is building a booking feature with database, server, and interface parts. He has been acting as the manager of several Claude Code sessions: deciding who does what, copying notes between them, and chasing each for progress. He would like Claude to take over that managing.

Agent teams in Claude Code are built for this. An agent team is a set of coordinated sessions managed by a lead, with a shared task list and messaging between the agents. Claude splits the project into pieces, assigns them, supervises the workers, and keeps them in sync.

Daniel should know that agent teams are experimental and disabled by default, so they have to be turned on before he can use them. Teammates also aren't isolated in worktrees (separate git checkouts), so each should own different files.